A Claude Tag Bundle credential takes effect at the moment Claude makes a request. Say a Bundle attached to your Slack support channel holds a credential for `billing.example.com`. Claude runs a command such as `curl` to call that host over HTTPS. Claude Tag then allows the request and adds the secret, or an access token that it gets by using the secret. Such credentials can be added with the Claude Tag API, a beta for Claude Enterprise organizations only.